Sometimes one presentation needs different fonts and colors from those Claude would normally apply. In Claude Slides, Claude uses your default design system or your organization's, but you can pick another for a single deck. Before sending your request, go to the message box and make your choice under + > Design system.